Confirming that Claude's actions are checked before they run in Claude Code's auto mode depends on how the session reaches Claude Models on Google Cloud (Anthropic managed), the Anthropic-run Claude API behind a Google Cloud project. Behind a gateway or proxy, the "Debug auto mode checks" steps apply. On a direct connection with Claude Code v2.1.319 or later, first send an auto mode prompt and let the reply arrive. Then run `/status`: the checks are running for the main conversation when `Enabled` appears in the **Auto mode server** row.